A cloud administrator reads the automatic comment that announces a new agent session on a GitHub ticket. The resource identifier in it names an AWS account that isn't hers, and she wonders whether something is broken.

The explanation is in LEARNINGS.md of Anthropic's archived riv2025-long-horizon-coding-agent-demo. It reports that `bedrock_entrypoint.py` hardcodes the fallback for `AGENT_RUNTIME_ARN`, the AWS identifier of the AgentCore runtime, to the original author's account and runtime ID. The pattern appears in three places:

```python
agent_runtime_arn = os.environ.get(
    "AGENT_RUNTIME_ARN",
    "arn:aws:bedrock-agentcore:<REGION>:<ORIGINAL_ACCOUNT_ID>:runtime/<ORIGINAL_RUNTIME_ID>"
)
```

When the environment variable is not set, the fallback string is used, and the "Agent Session Started" GitHub comment shows the wrong Runtime ARN. LEARNINGS.md rates the impact as "Cosmetic only, but confusing." Its remedy is to supply `AGENT_RUNTIME_ARN` as a runtime environment variable and remove the fallback strings.